Admin rights from a Claude Platform CLI sign-in don't stay inside one terminal. After `ant auth login --profile admin --admin`, the `admin` profile is active for your other shells as well, and any client there that follows the active profile, such as the `ant` CLI, can act as an admin. Switching back ends that exposure:

```bash
ant profile activate default
```

That command assumes `default` was active before. To know which name to restore, check the asterisk in the `ant profile list` output ahead of signing in.